A browser video app may need breakout rooms (called subsessions), real-time speech-to-text, a collaborative whiteboard, blurred or custom-image backgrounds, in-session chat, and a command channel that carries custom command messages. It may also have to record to Zoom cloud, stream to RTMP endpoints, share a screen or browser tab, start and stop the camera and microphone, and join or leave sessions. One JavaScript library supplies all eleven of these capabilities, according to the Zoom plugin's `video-sdk/web` skill for Claude: the Zoom Video SDK for Web.